**Q: I'm our tenant's first admin in Claude for Government. I can use the admin portal but not Claude itself, even though my group has a provisioning rule. Bug?**

This is expected behavior. The first administrator of a Claude for Government tenant starts in no organization, with access to the admin portal but not to Claude, and the same holds for any administrator added by email address. Provisioning rules, which place people by directory group synced over SCIM, don't place an account that is in no organization.

A sign-in rule for your email domain does place you, though it applies to everyone on that domain who signs in while it exists. You can also contact Anthropic to be placed.